The absence of a logged event does not show that a plugin archive went undownloaded in a Claude Enterprise organization, for two reasons. The Plugins API delivers a version's files whether or not an event gets written, and downloads of archives belonging to organization-owned plugins are left unrecorded. Counting `claude_plugin_archive_accessed` events, which concern member-owned plugins only, can therefore miss downloads. This limit applies to the Activity Feed of the Compliance API.